**Briefing: when to comply, negotiate or stay silent after a cease-and-desist**

This briefing covers three options in receive mode (`/ip-legal:cease-desist --receive`) of the cease-desist skill, from the ip-legal plugin in Anthropic's claude-for-legal repository, and the earlier findings that inform them.

**From the letter.** Step 1 has Claude record sender, recipient, delivery method and date, asserted right, alleged conduct, legal basis, demand and any stated deadline, threats, and tone on a scale of firm, soft or scorched-earth. According to the skill, a letter signed by counsel is usually a serious one.

**From the recipient's own position.** Step 3 asks whether the record shows real infringement, what compliance would cost against a fight, and whether the sender is a troll or a real claimant, using public dockets if time permits. Brand equity, customer relationships and precedent for similar inbound letters also count.

**Complying quickly** suits a colorable claim (one a reasonable practitioner would make) where compliance is cheap and fighting isn't worth it. The sender may point to the concession later, and future assertions may be emboldened, so written confirmation stays narrow and concedes no broader theory.

**Negotiating** works where a middle-ground deal exists, such as a license, coexistence or a rebranding timeline. The first moves are a holding letter and an opening negotiation track. It takes time and care over settlement communications, because a label alone does not earn protection under FRE 408 or a state equivalent; substance and context do.

**Ignoring and preserving** is for a frivolous claim from a sender with no apparent capacity to sue, where the deadline carries no legal consequence. A legal hold is required regardless. Silence can be used as non-denial in some contexts, and a filing may follow.